# Helpers in v1 of the Anthropic Python SDK

The Anthropic Python SDK includes helpers such as `messages.parse()`, `messages.stream()` and the beta tool runner, `client.beta.messages.tool_runner()`. Code written for the `0.x` releases meets a few changes in them after the upgrade to v1.

The tool runner formerly offered client-side compaction through `compaction_control=`, which summarised the conversation at the cost of an extra round-trip. Version 1 removes that argument in favour of server-side compaction, a beta feature configured with `context_management`:

```python
runner = client.beta.messages.tool_runner(
    ...,
    betas=["compact-2026-01-12"],
    context_management={
        "edits": [
            {"type": "compact_20260112", "trigger": {"type": "input_tokens", "value": 100_000}}
        ]
    },
)
```

The trigger value must be 50,000 tokens or more. Further options include `pause_after_compaction` and custom `instructions`.

Structured output now depends on what you pass. A class still goes to a helper as `output_format=Model`. A schema written as a dict goes in `output_config={"format": {...}}`, and this holds for helpers and message methods alike. Streaming such output is the job of `messages.stream(...)`. The old form `messages.parse(stream=True)` would crash, and the argument has been removed from both `messages.parse()` and `beta.messages.parse()`.

Some imports around these helpers change too. In `anthropic.lib.tools.agent_toolset`, the constant `READ_MAX_BYTES` gives way to `DEFAULT_MAX_FILE_BYTES`. In `anthropic.types.beta`, `BetaRequestDocumentBlockParam` replaces `BetaBase64PDFBlockParam`. Annotations that used `anthropic.Transport`, `anthropic.ProxiesTypes` or `anthropic._types.AsyncTransport` switch to `httpx2.BaseTransport`, `httpx2.Proxy` and `httpx2.AsyncBaseTransport`, from the HTTP library that v1 is built on.